Whether a member holds a badge for a Claude Academy course shows in one field of the enrollment: null means no badge, and an RFC 3339 timestamp such as `2026-12-08T18:04:10Z` gives the time of issue. That field is `badge_issued_at`. Two more fields, `created_at` and `updated_at`, use the same timestamp format. All three are returned by the Claude API's beta List Academy Enrollments endpoint (`GET /v1/organizations/academy/enrollments`), which requires an Admin API key with the `read:academy` scope. It is limited to Claude Enterprise organizations and closed to Claude Platform (Claude Console) organizations and organizations with HIPAA readiness enabled.